Delivering all of a job's output does not close the call. If the last lines went to Claude in a block marked `status: "running"`, the call's latest result on the Claude Messages API still says that the work is going on. The application ends the call with one more `tool_result` for the same `tool_use_id`, holding a brief line such as `Job 12 has finished.` That closing block is the final result in async tools, the feature for answering slow tool calls right away and sending outcomes later.